# Dialogue: Which Claude Platform Role Should the New Hire Get?

Two engineers are setting up access to their Claude Platform workspaces, the units that divide an organization's API usage by project or team.

**Priya:** Tomas will build in the prototypes workspace, but in the production workspace he only needs to try prompts. Does that take two accounts?

**Dan:** One is enough. Roles are set per workspace. Make him a Workspace Developer in prototypes, so he can create and manage API keys and use the API, and a Workspace User in production, which gives him the playground only.

**Priya:** What about Workspace Limited Developer for production?

**Dan:** That role also creates and manages keys and uses the API. What it loses is in the Claude Console interface. For Claude Managed Agents, he couldn't open or start sessions, open memory stores, or manage deployments. On the Files page, he couldn't download or delete files.

**Priya:** So session content would be out of his reach.

**Dan:** Not really. Those limits help prevent someone from seeing session content by accident, and they aren't a security control. With an API key or `ant auth login`, he would have exactly what a Workspace Developer has. If you script the assignment, the Admin API calls the role `workspace_restricted_developer`.

**Priya:** And can a prototypes key touch production resources?

**Dan:** That depends on scope. A Developer API key is scoped either to one workspace or to the organization. A workspace-scoped key reaches only that workspace's resources. An organization-scoped key picks its workspace call by call, through a workspace ID header sent on each Claude API request.